Brex's Data team and Product AI team were planning next-generation applications of Claude Code, Anthropic's agentic coding solution, as of October 2025. The Data team was preparing for previously untouchable projects, such as analyzing trillions of credit card transaction itemization data points, work too tedious to justify before Claude Code made it feasible. It was also developing role-specific agents, including one to power RevOps tasks. The Product AI team envisioned more sophisticated context management, with documentation that updates itself automatically and context that stays decentralized yet accessible.